# Turns and their three events in Claude Code mods

In Claude Code, a turn is all the work Claude does in response to a single prompt. A mod follows that work with hooks, JavaScript handlers registered through `on(eventName, handler)`, on three events that mark its beginning, its requests to the model, and its end.

**`turn.start`** fires as the turn begins, and a hook can only observe it. Its `e.turnId` is the identifier that ties the turn to the events that follow. From Claude Code v2.1.299, a subagent's turn also fires `turn.start`, with `e.agentId` set.

**`turn.step`** fires just before Claude Code sends one request to the model. Because a turn that uses tools sends several requests, one turn can produce several steps. A hook has three options here: read the token usage of the request, redirect it to another model with `next({ ...e, model })`, or answer it without calling the model at all. Subagents' requests fire it too, with `e.agentId` set, so a hook meant for the main conversation checks that field.

**`turn.complete`** fires when the turn ends, whether it finished or the user interrupted it, in which case `e.isAborted` is `true`. It carries a summary of the turn:

- `e.reason`: `answer`, `aborted`, `refusal`, or `error`
- `e.answer`: Claude's final text
- `e.durationMs`: how long the turn took
- `e.usage`: token totals for the turn

A subagent's turn fires it with `e.agentId` set. In the main conversation, a `turn.complete` hook can do more than observe: returning an object with a `text` field, such as `{ text: 'Done in 12 seconds' }`, displays that line under Claude's answer.